**Q: Our billing subagent belongs to another team here, has its own persona, a huge prompt and lots of tools. Surely single-agent-loop-kit would say it needs to stay separate?**

None of those earns a separate context in the audit of Anthropic's single-agent-loop-kit. If a different internal team owns the subagent, ownership moves to the skill and its eval. A persona doesn't count, because one agent should have one voice. A long prompt is handled by a skill, whose body loads only when needed. Many tools are handled by tool search, which loads tool definitions on demand.

A fifth non-reason is fixed steps. Those are a workflow, which is plain code, so such a subagent gets `fold`: the fixed part goes inside a tool, and whatever needs judgment goes in a skill.